While long refactoring jobs run, a data engineer keeps scrolling the Claude Code transcript to see whether Claude is still working and how many tools it has used.

A small mod, a Claude Code plugin with JavaScript hooks, can show both at the `BesidePrompt` render site, the space beside the prompt at the bottom right of the terminal. One hook counts `tool.call` events and asks for a redraw with `$.ui.invalidate`. The other reads `e.props.isWorking` to choose `busy` or `idle`, and passes the event on when the status is wider than `e.props.maxColumns`:

```javascript
let calls = 0

on('tool.call', async ($, e, next) => {
  calls += 1
  $.ui.invalidate('ui.render')
  return next(e)
})

on('ui.render', { component: 'BesidePrompt' }, async ($, e, next) => {
  const { Text } = $.ui.resolve(e)
  const status = (e.props.isWorking ? 'busy ' : 'idle ') + calls
  if (status.length > e.props.maxColumns) return next(e)
  return Text({ children: [status] })
})
```

This needs Claude Code v2.1.331 or later and, in the terminal, fullscreen rendering (`/tui fullscreen`).